MYOB MCP is the name that the MYOB listing in the Claude plugin marketplace gives to its integration. The listing says that MYOB MCP provides a fast, read-only view of a user's MYOB Business numbers. The figures it covers range from profit and loss to sales, receivables and payables, and the listing says they come with plain-language summaries and clear tables. The feature is currently in beta.